Suppose a hillclimb eval report (claude-api skill, state schema v2) has 50 cases for the baseline, and only 46 of them are also present for variant `v1`. The paired comparison between the two counts 46 cases, because only shared cases are paired. If its confidence interval runs from 0.02 to 0.10, zero lies outside it and the difference is flagged as significant. An interval from -0.02 to 0.10 would not be flagged. The `PairedDelta` object records the count in `n` and the flag in `significant`:

```json
{ "mean": 0.06, "ci_lo": 0.02, "ci_hi": 0.10, "n": 46, "significant": true }
```